**Decision guide: choosing components for a Claude Code plugin**

A Claude Code plugin can combine several kinds of component. Phase 2 (Component Planning) of `/plugin-dev:create-plugin`, a command in the plugin-dev toolkit, matches each need to one of five types.

- If the plugin supplies specialized knowledge, or an action the user starts (deploy, configure, analyze), choose a **skill**.
- If it performs an autonomous task such as validation, generation or analysis, choose an **agent**.
- If it reacts to events, for validation or notifications, choose a **hook**.
- If it connects to an external service such as a database or API, choose **MCP** (Model Context Protocol) integration.
- If users need to configure it, add **settings** in `.local.md` files.

A slash command that users invoke belongs in the first branch. The command calls the `commands/` directory a legacy format and says that new plugins should put such commands in `skills/<name>/SKILL.md`. The two load identically and differ only in file layout, so `commands/` is still an acceptable legacy alternative.

Claude must load the plugin-structure skill with the Skill tool before this phase. It then notes how many of each type are needed, what each does and roughly how it is triggered or used, and shows a plan for the user to confirm or adjust:

```
| Component Type | Count | Purpose |
|---|---|---|
| Skills | 5 | Hook patterns, MCP usage, deploy, configure, validate |
| Agents | 1 | Autonomous validation |
| Hooks | 0 | Not needed |
| MCP | 1 | Database integration |
```

Each choice brings follow-up questions in Phase 3. A hook needs its events, its basis (prompt or command) and its validation criteria settled. An MCP integration needs a server type, an authentication approach and a list of tools. Settings need their fields, which are required or optional, and defaults.